To use Claude without leaving the apps they already work in, people have three integrations named on Anthropic's product overview page. Slack users reach it through Claude Tag, those working in Microsoft 365 apps through Claude for Microsoft 365, and anyone browsing in Chrome through Claude in Chrome. Outside those apps, Claude itself is available in a web version, a desktop version and on a phone.